**`build_grader_prompt(answer, rubric)`**

`build_grader_prompt` is the Python function that serves as the grader prompt template in the Claude Cookbook recipe "Building evals" (March 3, 2024). It tells Claude to expect an assistant's answer and a rubric, which states what makes the answer correct or incorrect. The two values go into `<answer>` and `<rubric>` tags, and the function returns a messages list holding a single user turn.

```python
def build_grader_prompt(answer, rubric):
    user_content = f"""You will be provided an answer that an assistant gave to a question, and a rubric that instructs you on what makes the answer correct or incorrect.
Here is the answer that the assistant gave to the question.
<answer>{answer}</answer>
Here is the rubric on what makes the answer correct or incorrect.
<rubric>{rubric}</rubric>
An answer is correct if it entirely meets the rubric criteria, and is otherwise incorrect.
First, think through whether the answer is correct or incorrect based on the rubric inside <thinking></thinking> tags. Then, output either 'correct' if the answer is correct or 'incorrect' if the answer is incorrect inside <correctness></correctness> tags."""
    messages = [{"role": "user", "content": user_content}]
    return messages
```